**Auto mode checks on Amazon Bedrock**

Auto mode checks are reviews of Claude's actions that happen before those actions run. When Claude Code is connected to Amazon Bedrock and is in auto mode, it asks Amazon Bedrock to perform these checks by default. Subagents have exceptions: Claude Code doesn't request checks for subagents on Sonnet 4.5, Opus 4.1, or older models, and checks for subagents on Haiku 4.5 and Opus 4.5 require Claude Code v2.1.341 or later.